`authService->SetEvent(authListener)` has to come before `authService->SDKAuth(authContext)` in the Zoom Meeting SDK for Windows. The first call attaches the listener that receives authentication callbacks, and the second starts authentication. The Zoom plugin's troubleshooting guide marks this order as correct and marks the reverse as wrong, since a listener set after `SDKAuth()` is too late for the callbacks to work.

```cpp
// CORRECT: Set listener before SDK actions
AuthServiceEventListener* authListener = new AuthServiceEventListener(&OnAuthComplete);
authService->SetEvent(authListener);
authService->SDKAuth(authContext);  // Now callbacks will work
```